Aravind Putrevu, Developer Relations Lead at CodeRabbit, described in Anthropic's case study the difficulties behind his company's Claude-powered code review. "Teams struggled with manual review bottlenecks, inconsistent quality checks, and growing technical debt," he said. Putrevu allowed that basic linting, which means automated checks for programming style and errors, and static analysis tools did help. His objection was that, unlike human reviewers, those tools could not understand code context or provide nuanced feedback.